Midnight passes during an amateur observatory's all-night session, and the planning assistant's code goes back to correct the date it announced at dusk. From then on, Claude Fable 5.2 has lost the reasoning behind its target list.

The correction is an edit. With preserved thinking, the Claude API matches each `thinking` block's `signature` against the system prompt, tools and every earlier message, so changing old text invalidates the blocks after it.

Leave the original announcement as sent and append a new message holding only the delta, saying what changed:

```json
{"role": "system", "content": "Date: March 15 (was March 14)"}
```

A plain system message needs no beta on Claude Fable 5.2 and is placed after a user message. Other session facts follow the same form, for example "Primary working directory: /repo/worktrees/x (was /repo)".